**User confirmation before an MCP App saves a file**

No file from an MCP App starts downloading until the user agrees. After the app's script sends a request with `app.downloadFile`, Claude displays the requested files and waits for a click on the **Download** button. This prompt is titled **Download file** when the request holds one file and **Download files** when it holds several. An MCP App is the interactive UI that an MCP server renders inside Claude. Requests that include a blocked file type, such as `.exe`, never reach the prompt, because Claude refuses them outright.